Preserved thinking on the Claude API has a prefix check that certain edits to a conversation can fail. With async tools (slow calls answered right away with `status: "running"`), running results and late results pass it. Edits that can fail it include adding the wait tool entry, editing that entry, and editing a result that comes before a response with a thinking block. The outcome of a failed prefix check depends on the model.